The clinical-trial-protocol skill in Anthropic's anthropics/healthcare GitHub repository lists five missing-data sensitivity analyses for protocol Section 9.4.10, in its step file `04-protocol-operations.md`. Complete case uses observed outcomes only and rests on the MCAR (missing completely at random) assumption. Worst-case assigns the worst outcome to the intervention arm and the best to control, a conservative choice. Best-case does the reverse and is optimistic. Tipping point identifies the assumptions that would change the conclusions. Pattern-mixture models outcomes by missingness pattern, and it applies if the missingness is potentially informative.